A new workspace owner at an architecture studio finds that colleagues can ask the owners to hook Claude up to other tools. Tomás wonders whether the studio had always allowed this or whether someone switched it on recently.

He can check the Claude Compliance API activity feed at `GET /v1/compliance/activities`. Inside a `ClaudeOrganizationSettingsUpdated` activity, the `updates` array may contain an entry of type `connector_requests_opted_in`. It records a change to the organization's opt-in to connector requests, which lets members ask the organization's owners to add a connector.

```json
{
  "type": "connector_requests_opted_in",
  "previous_value": null,
  "current_value": true
}
```

A null `previous_value` means the organization had never opted in or out before. Only the first activation of the "Let members request connectors" switch sets this opt-in; later toggles are recorded as `disabled_admin_request_types` changes.